The PR Review Toolkit (`pr-review-toolkit`) is a plugin in Anthropic's `claude-plugins-official` GitHub repository. It bundles 6 specialized agents for reviewing pull requests (PRs), and each agent concentrates on one aspect of code quality. Between them they cover code comments, test coverage, error handling, type design, code quality and code simplification. A developer can call on a single agent for a targeted review, or use the agents together for a comprehensive analysis of a PR.